A newsroom research tool is about to attach three hosted data services, and the developer has to pick a label for each. Copying the host and port from the address looks convenient, as does reusing the vendor's full marketing title.

With the MCP connector (beta, Messages API), that label is the `name` of a Model Context Protocol (MCP) server, and Claude Opus 5.6 and Claude Sonnet 5.6 requests are checked for it. An empty name, an overlong one, or one with an unsupported character such as a colon gets a 400 error with code `mcp_server_name_invalid`. The safe choice is a short name built from ASCII letters, digits, hyphens and underscores, such as `example-mcp`. The same string is then repeated in the toolset's `mcp_server_name`.

```json
{
  "type": "url",
  "url": "https://example-server.modelcontextprotocol.io/sse",
  "name": "wire_feed-1"
}
```

```json
{ "type": "mcp_toolset", "mcp_server_name": "wire_feed-1" }
```